A school's timetable builder runs for a long stretch, and the vice principal wants interruptions only when they count: before last term's schedule is overwritten, or when a teacher's availability is unknown. She also dislikes turns that close with "I'll sort that out next."

Claude Fable 5 can be given a short checkpoint instruction, meaning a rule for when a long-running workflow stops for a person:

```text
Pause for the user only when the work genuinely requires them: a destructive or irreversible action, a real scope change, or input that only they can provide. If you hit one of these, ask and end the turn, rather than ending on a promise.
```

Overwriting the schedule is the destructive case, and the missing availability is input only the user has. Discovering that a second campus must be included would be a real scope change. In each case the model is told to ask and end its turn.